**The Git MCP server: read-only?**

No. The Git server, a current official Model Context Protocol (MCP) reference server, provides tools to read, search and manipulate Git repositories. Reading and searching are only part of what it offers, because its tools can also change a repository.

An MCP server is what lets a Large Language Model securely access tools and data sources, so the Git server is the reference server that fits when you want a model to work with a Git repository. It is a Python-based server, published as `mcp-server-git`, and its source code is under `src/git` in the `modelcontextprotocol/servers` repository on GitHub.